Running the installer a second time seemed like the easy way to get a fresh signing authority, so a developer at a wedding venue marketplace tried it. The fingerprint afterward was identical.

That is how the setup component of a Claude Enterprise MCP tunnel behaves: it keeps a stored certificate authority (CA) when it runs again. Replacing a CA that setup created means deleting the stored CA and then running setup. This applies only if no certificate was supplied at deployment; Helm values with `caSecret` or `serverCertSecret` call for another procedure.

Work in the cluster or, on Docker Compose, on the first host. Before deleting anything:

1. Confirm that the tunnel has room for a new CA under its limit of two.
2. Print the old CA fingerprint and record it.
3. Ask an Owner to create a setup token for this tunnel under **Setup tokens**.